**Four readings of Claude Tag API output, corrected**

The Claude Tag API (beta, limited to Claude Enterprise organizations) reports Claude's settings in Slack channels and workspaces. Each statement below is a conclusion that an auditor might draw from a response, followed by what the response supports.

*"This channel isn't in List Slack Channels, so Claude has no configuration there."* The list contains only channels that are set up. A channel outside it stores no settings of its own and follows its workspace, so the workspace, read with inherited values, is the place to look.

*"The Bundle has two targets, so it's attached in two places."* A Bundle is a named set of access such as connectors and repositories, and its targets show only attachments to channels and workspaces. The same Bundle might also be attached to the Slack defaults (the organization-wide values set in claude.ai) or to a rule that covers many channels. Those attachments must be checked in claude.ai.

*"The `sources` object says that the channel sets this value, so Claude uses it."* Consider this fragment of `sources`:

```json
{
  "model": {
    "type": "slack_channel",
    "slack_channel_id": "slch_011CZkZmRt4vNq8sHbYw2KdX"
  }
}
```

The type `slack_channel` marks the channel's own value. If the channel is shared across Slack Enterprise Grid workspaces, however, Claude might apply nothing but the Slack defaults, regardless of what the API returned.

*"`enabled` is `false`, so Claude is off in this shared channel."* For a channel shared across Grid workspaces, a second workspace matters too. When Claude is turned on for the same channel under that other workspace, Claude can be on in the channel.